# Post-incident review: a nightly job that sometimes came back empty

**Summary.** A Python job used Claude Managed Agents (beta) to produce a text summary each night. On some runs the job found no summary, although the agent had written one.

**How the job worked.** Its input was mounted with `mount_path` `/data.csv`, which the agent read at `/mnt/session/uploads/data.csv`. The agent saved its summary under `/mnt/session/outputs/`, the directory whose contents appear in the session-scoped Files API list. The job listed files once, at the moment the session went idle.

**Cause.** Idle status does not prove that outputs are listed. A file written to the outputs directory appears shortly after the agent finishes writing it, sometimes a few seconds after the session is idle.

**Fix.** The job now repeats the listing after a short delay when the expected file is absent. Once a file is in the list, its upload is complete, so the download can start immediately.

```python
files = client.beta.files.list(
    scope_id="sesn_abc123",
    betas=["managed-agents-2026-04-01"],
)
for file in files:
    print(file.id, file.filename)

content = client.files.download(files.data[0].id)
content.write_to_file("output.txt")
```

**Note for other teams.** This call is `GET /v1/files`, and filtering it by `scope_id` needs the `managed-agents-2026-04-01` beta header sent explicitly. TypeScript and Ruby share the Python name `client.beta.files.list()`. Go and C# use `client.Beta.Files.List()`, Java and Rust use `client.beta().files().list()`, PHP uses `$client->beta->files->list()`, and the CLI command is `ant beta:files list`.